**Rolling back an organization-owned Plugin, and the pin it leaves**

Rolling members back to an earlier stored version of an organization-owned Plugin is possible through the Claude Platform Organization API, but the change pins the served version, fixing which one members get. At present neither the API nor claude.ai offers a way to undo the pin. Versions uploaded through the API afterwards are kept in storage without altering what is served. The request that selects the served version is `POST /v1/organizations/plugins/{plugin_id}`, named Update Plugin.